**Which client ID a connector's test server uses**

For the beta **Continue with Claude** sign-up, a developer keeps a test server: a duplicate connector and authorization server unused by the listing. The client ID given to that server comes from its own Claude Console OAuth app, distinct from the main one. That app registers the test server's redirect URI, matches the main app's client type (confidential client, for example) and setup, and can stay unpublished. It is called the test app.